**Calling `client.beta.agents.create` with `mcp_servers` and `tools`**

`client.beta.agents.create`, called on a Python SDK client, is where Model Context Protocol (MCP) servers are attached to an agent in Claude Managed Agents (beta). `mcp_servers` declares the server, and `tools` can list the built-in toolset next to the server's toolset:

```python
agent = client.beta.agents.create(
    name="GitHub Assistant",
    model="claude-opus-5-6",
    mcp_servers=[
        {"type": "url", "name": "github", "url": "https://api.githubcopilot.com/mcp/"},
    ],
    tools=[
        {"type": "agent_toolset_20260401"},
        {"type": "mcp_toolset", "mcp_server_name": "github"},
    ],
)
```

The call carries no token. AgentCore Gateways replace server URLs when the platform is Amazon Bedrock.